To change or turn off the keys that open Claude or start dictation from any Mac app, which are the shortcuts of the quick entry feature, open Claude Desktop and go into its settings. The location depends on the layout: the older one places them in **Settings > System** under **This computer**, and otherwise they are found in **Settings > Desktop app**.